**Q: Zoom QoS summary for webinar participants: same scope as for meetings?**

A: No, meetings and webinars have separate scopes. The granular OAuth scopes reference in the partner-built Zoom plugin for Claude (anthropics/knowledge-work-plugins) lists both endpoints under QSS, in its Dashboards table. "List meeting participants QoS Summary" uses `dashboard:read:list_meeting_participants_qos:admin` or `dashboard:read:list_meeting_participants_qos:master`. "List webinar participants QoS Summary" uses `dashboard:read:list_webinar_participants_qos:admin` or `dashboard:read:list_webinar_participants_qos:master`. The names differ only in the word `meeting` or `webinar`. Each endpoint is listed with an `:admin` form and a `:master` form, and neither has a version without a suffix.